`code_execution`, at the top level of a model's `capabilities` in the Claude Models API, is the check for programmatic tool calling: whether code Claude runs in the code execution tool can call the request's other tools. It differs from `server_tools.code_execution`, which only says the tool is accepted. Claude Haiku 4.5 reports these values:

```
server_tools.code_execution.supported: true
code_execution.supported: false
```

So Claude Haiku 4.5 accepts the code execution tool, but code it runs there can't call the request's other tools.